Marisol runs operations at a food bank that has just bought Claude seats. A few sit unused, and she suspects that two grant writers draft proposals in personal AI accounts she can't see. Her instinct is to book a training session and circulate a list of clever use cases.

Claude Academy's tutorial for nonprofits on data handling and an AI use policy puts a different step first. Training and use cases are part of the answer, but the organization begins by putting in writing how to use AI safely at work and what the guardrails are. That advice holds whether the rollout is just starting or already under way. The tutorial builds this foundation in three phases and covers both Team and Enterprise plans. It isn't product training or a settings walk-through, so Marisol plans her training session separately, after the written rules exist.